**Conformance test requirement for MCP Standards Track SEPs**

The conformance test requirement is a gate in the Model Context Protocol (MCP) proposal process. It applies to a Standards Track Specification Enhancement Proposal (SEP) that introduces or modifies observable protocol behavior. Such a SEP cannot reach `final` until the conformance repository, github.com/modelcontextprotocol/conformance, has three things: a scenario tagged with the SEP number that targets the repository's draft spec-version tag, a traceability file named `sep-NNNN.yaml`, and that scenario passing against the SEP's reference implementation. Process SEPs, Informational SEPs and Standards Track SEPs with no observable protocol behavior are exempt.